`shared/latency-optimization/latency_probe.py`, shipped with the claude-api skill, is a probe script for latency work on the Claude API. Its job is narrow: it times a single request shape, and it does so without the application having to run. The script belongs to the skill's `latency-optimize` workflow, which aims to cut the time per completed task. A timing from the probe does not make a change a win. The workflow also requires the project's eval to show that quality held, and it labels timings "quality not checked" when there is no eval.